Users of a recipe-planning assistant ask a question, go off to cook, and reply about twenty minutes later. The developer turned on automatic prompt caching in the Claude API, yet these returning messages are not served from cache.

The cause is the TTL, the lifetime of a cache entry. The breakpoint that automatic caching places defaults to a 5-minute TTL, which a twenty-minute pause outlasts. The top-level `cache_control` field also accepts `ttl: "1h"`:

```json
"cache_control": {"type": "ephemeral", "ttl": "1h"}
```

The 1-hour TTL carries a 2× write price, which pays off when requests sharing a prefix start 5 to 60 minutes apart. Claude Fable 5.2, Claude Fable 5.1 and their Mythos counterparts are an exception: staying on the 5-minute TTL and re-sending the previous request with `max_tokens: 0` shortly before expiry is usually cheaper there.